`ZoomMtg.setZoomJSLib()` is the call that selects the China-specific CDN in the Zoom Meeting SDK for Web. For users in China, the Zoom plugin in Anthropic's knowledge-work-plugins repository passes it `'https://jssdk.zoomus.cn/{VERSION}/lib'` as the first argument and `'/av'` as the second. Order matters here: the library location has to be set before `ZoomMtg.preLoadWasm()`, the function that preloads WebAssembly.

```javascript
// Set before preLoadWasm()
ZoomMtg.setZoomJSLib('https://jssdk.zoomus.cn/{VERSION}/lib', '/av');
```